**I'm new to integrations and this vendor's login flow makes no sense to me. What's a quick way to understand it?**

Anthropic's guide "How to integrate APIs seamlessly" (October 27, 2025) recommends pasting the API documentation into Claude.ai, the web interface for Claude, and asking specific questions about the authentication requirements. According to the guide, Claude then breaks down OAuth2 flows, token refresh cycles and header requirements in plain language. Ask about the exact step that confuses you. One of the guide's sample questions shows the level of detail: "Why might OAuth tokens expire during multi-step checkout flows?"